**Incident walkthrough: a connect token turns up in a build log**

At 14:02 an engineer spots an MCP tunnel connect token in a shared build log. A connect token is the credential that a cluster or host uses to connect to the tunnel. The organization uses Claude Enterprise, and the tunnel is a research preview tunnel whose page in claude.ai says "Use connect tokens for this tunnel."

**14:05, sorting the leak.** The team confirms that no Beta token, Tunnels API key, cluster, host or Owner's account could be exposed. The leak therefore falls under the remaining case, in which anything else is exposed. That case forks: the compromised-tunnel procedure if a compromise case applies, and otherwise the standard response to a leaked token. None applies, so the team takes the standard response.

**14:10, the revoke.** The Owner finds the token under **Connect tokens** by its partial **Token** value and selects **Revoke** in its three-dot menu. From this point the token can't open a new connection. Each cluster or host that uses it disconnects until it gets a new token.

**14:11, what remains open.** Connections that the token already holds don't necessarily close at once. They end within about 5 minutes, so by about 14:15. During an outage of Anthropic's token check the limit is 1 hour, which would mean 15:10.

**Exposure in that window.** Whoever copied the token can still take requests meant for the team's MCP servers, and those requests can fail. Holding only the token, that person can't read them.

The team doesn't wait for the connections to end. It goes on to check the tunnel's certificates and tokens, and then deploys new connect tokens.